**Which `/claude-api` workflow follows `build-eval`?**

Once `/claude-api build-eval` has produced a runnable eval and a baseline score for a Claude app, the next command depends on why the eval was wanted in the first place.

**"We want the score to go up."** Use `/claude-api hillclimb`. It is the workflow for hill-climbing on an eval, meaning working to improve the score from the baseline.

**"The app costs too much."** Use `/claude-api cost-optimize`, which aims to reduce spend while quality holds.

**"The app answers too slowly."** Use `/claude-api latency-optimize`. Its target is response time, under the same condition that quality holds.

**"We plan to switch to a newer model."** If that move hasn't happened yet, use `/claude-api migrate`.

The two optimize commands are easy to mix up because they share the quality condition. They differ in what is being cut: money for `cost-optimize`, time for `latency-optimize`.

One exception changes the routing. When one of these workflows was what led into `build-eval`, there is no new command to choose. Finish making the eval durable, then return to the workflow that was already under way.

Making it durable normally means committing the eval to the repo, and it matters whichever path is taken. A new model or a rewritten prompt has to be scored again, as does next quarter's traffic, and the eval is useful only if it is still there to be rerun.